Prompt caching is a feature of the Claude Platform that lets developers cache frequently used context between API calls. Its effect is to reduce both cost and latency for long prompts. Anthropic describes it as effective in one kind of situation above all: a developer wants to send a large amount of prompt context once, and then refer back to that same information repeatedly in subsequent requests.